**Q: Can traffic from Claude Code's sandbox go through a proxy I run? And is there anything for reading HTTPS requests?**

To use your own proxy, set `sandbox.network.httpProxyPort` for the sandbox's HTTP traffic and `sandbox.network.socksProxyPort` for its SOCKS traffic. Both keys can go in any settings file: user, project, local, or managed.

Reading HTTPS is handled by a different key. `sandbox.network.tlsTerminate` has the sandbox proxy terminate TLS so that it can read HTTPS requests. Its scope is tighter: only user settings (`~/.claude/settings.json`) or the managed settings your organization deploys. It does not belong in `.claude/settings.json` or `.claude/settings.local.json`.